Matching Claude API spans to the size your observability platform will take is a per-destination adjustment in the Claude Console's OpenTelemetry settings. The Console proposes a value from the selected **Provider**; edit it if your platform accepts a different amount, or clear it to have each span carry as much content as the API allows. You see the control only when **Span content** is set to **Full content**. Open **Advanced** in the **Traces** section and look for the optional **Maximum content size in MB**.